An event parser for a documentation-writing agent crashes on one refused tool call. The code reads the name of the policy responsible for every outcome, and on this event the object that holds it is missing.

Tool use events in Claude Managed Agents (beta) normally carry `evaluated_permission`, the outcome of the permission check, and `evaluation`, an object naming the policy that produced it. There is an exception when the agent names a tool that is not enabled in the session. The server denies that call without evaluating any policy, so there is no policy to report. The event has `evaluated_permission: "deny"` and no `evaluation`.

The parser should treat `evaluation` as optional. Changing a permission policy isn't the remedy for this denial, because a policy controls when an enabled tool runs. The thing to check is which tools the session has enabled.